Settings > Memory is where users turn Claude's memory on and control what Claude remembers, as Anthropic directed in its August 25, 2026 announcement. Memory settings hold Topics, a list of files covering everything Claude remembers, each of which can be read, edited, or deleted. The option to have Claude remember sensitive topics is also turned on in Memory settings.